A data engineer reads two inline review comments on his pull request. One includes a fix he can commit directly, and the other only explains the fix in words. He wonders why they differ.

The `/code-review` command in Anthropic's code-review plugin (anthropics/claude-plugins-official) decides this by the size and completeness of the fix when it posts comments with `--comment`. Every comment gives a brief description of the issue. A small, self-contained fix also gets a committable suggestion block. For larger fixes, defined as 6+ lines, structural changes, or changes spanning multiple locations, the comment describes the issue and the suggested fix without a suggestion block.

A stricter rule applies on top: "Never post a committable suggestion UNLESS committing the suggestion fixes the issue entirely." If follow-up steps are required, `/code-review` leaves no committable suggestion, even when the edit itself is short.